A voice network administrator at a logistics firm wants a script that brings new peered numbers in, edits existing ones and takes retired ones out. He needs to know which permissions the script's Zoom app should carry.

These operations belong to Zoom Phone's Provider Exchange API. According to `granular-scopes.md`, the reference of granular OAuth scopes (per-endpoint permission strings) in the Zoom plugin for Claude, each action has its own scope: `write` for "Add peering phone numbers", `update` for "Update peering phone numbers" and `delete` for "Remove peering phone numbers". All three exist only with an `:admin` or `:master` suffix. In the `:admin` form, his list reads:

```
phone:write:peering_number:admin
phone:update:peering_number:admin
phone:delete:peering_number:admin
```

The alternatives are `phone:write:peering_number:master`, `phone:update:peering_number:master` and `phone:delete:peering_number:master`.